A podcast production tool in Ruby uses Claude Managed Agents (beta) to write show notes. It spots agent messages with a long namespaced constant, and Ruby SDK v2 for Claude API version `2026-10-21` no longer defines that constant.

In v2, required fields with one possible value are declared as constants and their enums are removed. Use the symbol for the comparison:

```ruby
# Before
event.type == Anthropic::Beta::Sessions::BetaManagedAgentsAgentMessageEvent::Type::AGENT_MESSAGE

# After
event.type == :"agent.message"
```

Where the tool builds model instances, `type:` now has a default and can be omitted:

```ruby
Anthropic::Beta::Sessions::BetaManagedAgentsTextBlock.new(text: "Hello Claude!")
```

The `type:` keyword of `client.beta.sessions.resources.add` can be dropped the same way. Requests written as hashes are different, since they still need their `type`.